**CI half-width for a binary pass rate**

The 95% confidence interval half-width expresses how uncertain a pass/fail eval score is when hill-climbing a Claude-powered app. With `n` test cases, each repeated `reps` times, it is approximately:

```
1/sqrt(n·reps)
```

Twenty-five test cases at 2 reps give about ±14 points, and 50 cases at 2 reps give about ±10. Since only the product of the two values enters the formula, test-set size and reps are two knobs on the same dial.